`mcp_toolset` grants an agent in Claude Managed Agents access to the capabilities that connected MCP servers expose, and the grant is made per server. Calls to these MCP tools are run by Anthropic's orchestration layer. The developer's application has no part in executing them, which separates MCP tools from custom tools, where the application handles the call and returns the result.